**Can I cut the extra API request from my spawn script?**

*Our spawn script for Claude Managed Agents (beta, self-hosted sandboxes) makes a GET request to the sessions endpoint on every launch. I inherited it, and it looks redundant. Safe to delete?*

Keep it if your sessions carry file references. The request is `GET /v1/sessions/{session_id}`, which returns the session along with its `metadata` field. The work item that the `ant` CLI claims from the environment's queue and hands to your script supplies the session ID, but it doesn't include the metadata. Without that GET, a spawn script or `--on-work` handler never sees the S3 path or commit SHA that was recorded on the session. It then has nothing to stage, and Anthropic won't mount the files for you.